# Troubleshooting self-hosted Claude Managed Agents on Kubernetes

These entries cover a new install of the `cma-server` and `cma-sandboxes` Helm charts. `cma-values.yaml` is the values file of the sandboxes chart, and a sandbox is the pod where a session's tools run.

**The port forward exits with an error.**

```bash
kubectl -n cma-server port-forward --address 127.0.0.1 svc/cma-server 8400:8400
```

Check whether another program holds port 8400, since `--address 127.0.0.1` makes the command fail in that case. Send nothing to the port yet, because that program could read your keys. Release the port, rerun the command, and connect to `127.0.0.1` rather than `localhost`.

**You aren't sure which environment to name.** The quickstart uses `compose-sandbox`, but the charts create one called `default`. Start sessions in `default`.

**The sandbox pod isn't in `kubectl -n cma get pods`.** By default a pod disappears about 5 minutes after the agent's turn ends. Ask the agent to run `hostname` again and look for that name beside the dispatcher's pod.

**Sandboxes won't start during a registry outage.** That is the default behavior. Set `image.pullPolicy` to `IfNotPresent` to use images that the nodes already have.

**Nodes run an old image.** Under `IfNotPresent`, reusing a tag causes this. Never reuse one.

**Existing sandboxes broke after an `egress.mode` edit.** This setting controls what sandboxes can reach, and switching to or from `closed` or `gateway` stops existing ones from working. Replacing them deletes their `/workspace` files, so settle the mode before real sessions.

**You don't know whether GKE needs a DNS line.** Cloud DNS for GKE, used by Autopilot clusters, needs `gke: {dns: cloudDns}`. NodeLocal DNSCache needs `gke: {dns: nodeLocalCache, kubeDnsUpstreamIP: <address>}`. This command prints the address:

```bash
kubectl -n kube-system get svc kube-dns-upstream -o jsonpath='{.spec.clusterIP}'
```